**Q: My understanding is that in the Claude SDKs I can get at the detailed failure code on any API error, no matter which error class was raised. Do I have that right?**

A: You do. The Claude SDKs' shared rules, as set out in the anthropic-sdk-rust CLAUDE.md, describe an API error body as having `error.type`, `error.message` and `error.details`. Inside the details, `error.details.error_code` names the specific failure. Every SDK error for an API response exposes all four of these, whichever class it is. The rule is stated for errors that come from an API response.